A podcast production service keeps its show-notes guidelines in a local folder named `example_skill`. The developer was about to write a loop that opens every file for upload so that an agent could use the guidelines.

The Anthropic Python SDK includes a helper for this. A folder holding `SKILL.md` and supporting files is a custom skill for Claude Managed Agents (beta), and `files_from_dir` from `anthropic.lib` supplies its contents to `client.skills.create`:

```python
import anthropic
from anthropic.lib import files_from_dir

client = anthropic.Anthropic()

skill = client.skills.create(
    files=files_from_dir("example_skill"),
)

print(f"Created skill: {skill.id}")
print(f"Latest version: {skill.latest_version_id}")
```

The returned object exposes two useful values. `skill.id` is the `skill_*` identifier to use when attaching the skill to an agent, and `skill.latest_version_id` identifies the newest version of the skill.